# How to Test a PKCE Implementation for Zoom OAuth

The PKCE guide in the Zoom plugin's OAuth skill (part of Anthropic's knowledge-work-plugins GitHub repository) lists three tests for an implementation of PKCE, the Proof Key for Code Exchange extension to OAuth 2.0. In PKCE, the code_verifier is a random string and the code_challenge is derived from it; the S256 method derives it with a SHA256 hash.

**Step 1: Check the format.** Call your function that generates the pair, named `generatePKCE()` in the guide, and inspect the output:

```javascript
const { code_verifier, code_challenge } = generatePKCE();

console.log('Verifier length:', code_verifier.length); // Should be 43-128
console.log('Challenge length:', code_challenge.length); // Should be 43 for S256
console.log('Verifier chars:', /^[A-Za-z0-9_-]+$/.test(code_verifier)); // true
console.log('Challenge chars:', /^[A-Za-z0-9_-]+$/.test(code_challenge)); // true
```

Expect a verifier of 43 to 128 characters and, with S256, a challenge of 43 characters. Both strings should consist of letters, digits, underscores and hyphens only.

**Step 2: Check the hashing.** Hash a known test verifier with SHA256 and confirm that the result matches its known challenge.

**Step 3: Check the token exchange.** Send a POST with curl to Zoom's token endpoint, replacing the placeholders with your own values:

```bash
curl -X POST https://zoom.us/oauth/token \
  -H "Authorization: Basic $(echo -n 'CLIENT_ID:CLIENT_SECRET' | base64)" \
  -H "Content-Type: application/x-www-form-urlencoded" \
  -d "grant_type=authorization_code" \
  -d "code=YOUR_AUTH_CODE" \
  -d "redirect_uri=YOUR_REDIRECT_URI" \
  -d "code_verifier=YOUR_CODE_VERIFIER"
```

The Basic header carries `CLIENT_ID:CLIENT_SECRET` encoded in base64, and the form-encoded body holds four fields. When the exchange succeeds, the response should include an `access_token` and a `refresh_token`, along with other fields.